A failed attempt to authenticate to the Claude apps gateway's admin API is audited with its client IP, method, and path, but without the key material that was presented. A request lacking both the `x-api-key` and `Authorization` headers gets the reason `no_credentials`. One whose `x-api-key` matches none of the configured keys gets `invalid_key`. One that sends `Authorization` alone and fails to verify as a gateway session in `admin.admin_groups` gets `bearer_rejected`. All three reasons appear on the `admin.denied` event.